**How do I print an agent's tool calls, keep its text, and fail loudly on errors?**

An April 2026 Claude Cookbook notebook shows a pattern for the Python Claude Agent SDK. Loop over the message stream and check each message's type. An `AssistantMessage` carries blocks in `msg.content`: log each `ToolUseBlock` by its `name` and `input`, and collect the `text` of each `TextBlock`. A `ResultMessage` with `is_error` set becomes an exception.

```python
from collections.abc import AsyncIterator
from claude_agent_sdk import (
    AssistantMessage, Message, ResultMessage, TextBlock, ToolUseBlock,
)

async def collect(stream: AsyncIterator[Message]) -> str:
    final = ""
    async for msg in stream:
        if isinstance(msg, AssistantMessage):
            for block in msg.content:
                if isinstance(block, ToolUseBlock):
                    print(f"[tool] {block.name} {block.input}")
                elif isinstance(block, TextBlock) and block.text.strip():
                    final += block.text
        elif isinstance(msg, ResultMessage) and msg.is_error:
            raise RuntimeError(msg.result)
    return final
```